**Approving bookings without approving every search**

Someone who books meeting rooms by chatting with Claude may want room searches to run without interruption but still want a say before each reservation is made. With an MCP server that offers a read-only `find_available_rooms` tool and a separate `book_room` tool, this is possible: the person picks always allow for the search tool and goes on approving bookings one at a time. The confirmation prompts appear when Claude is in Manual mode in chat, where it checks with the person ahead of using a tool.